**Q: Our gateway receives MCP event webhooks. How do we reject fakes, and how do we tell which server sent a delivery?**

SEP-3415, the Model Context Protocol (MCP) Events Extension (created 2026-10-05, status Final), uses two Standard Webhooks signature types. To reject forged or spoofed deliveries, verify the per-subscription HMAC (`v1,`) before processing anything.

That HMAC cannot prove which server sent the request, because the secret is shared with your endpoint. Server identity comes from asymmetric signing (`v1a,`), with the public key anchored to the server's trusted origin and not taken from the delivery. This lets a gateway allowlist known servers against impersonation. Asymmetric signing is optional, so a server may not offer it.